An in-house lawyer cleared a similar ad two years ago and wonders whether his old notes on what has to be disclosed still hold. The new ad includes a customer review.

The marketing-claims-review skill in the product-legal plugin of Anthropic's claude-for-legal repository does not assume that older rules are still in force. A review counts as a "disclosure overlay", a fact pattern that puts copy inside an additional disclosure regime. For such copy, the skill tells Claude to research the currently operative disclosure requirements in the applicable jurisdictions, including any platform policies and sector-specific rules, and to verify that they are current. Its reason is that these regimes are updated frequently.

The lawyer still has a check to make. The skill's output warns that the rules it cites were generated by an AI model and should be verified against a legal research tool for accuracy and current effective date.